The operations lead at a wedding-planning agency wants Claude to forget everything about a finished event's Slack channel. She hesitates because the planners still scroll back through the vendor conversations there, and she fears that a cleanup script would wipe or archive them.

Channel removal in the Claude Tag API, which is in beta and limited to Claude Enterprise organizations, does what she needs. Removing a channel deletes data held in Claude Tag, including the channel's settings, its sessions, and its memory, which is what Claude keeps about the channel between sessions. The Slack side is untouched: removal doesn't delete, archive, or change the Slack channel or any of its messages, so the planners keep their history. The API call makes the same removal that an organization owner makes in claude.ai, so scripting it gives the same result as the manual route.